**We already run Claude Managed Agents sessions in a cloud environment. How much has to change to execute tools on our own hardware?**

Little changes in the session code. There are four steps:

1. Create an environment with `config: {type: "self_hosted"}`. You get back an `env_...` ID.
2. Generate an environment key in the Console, on that environment's page. It looks like `sk-ant-oat01-...` and goes into `ANTHROPIC_ENVIRONMENT_KEY`.
3. Start a worker, the process that polls for work and executes tools, using `EnvironmentWorker.run()` from the SDK or `ant beta:worker poll` from the CLI.
4. Create sessions with `environment_id=env_...`, exactly as you do for cloud environments.

Your existing session creation only needs the new environment ID.